**The Data event list for Claude Platform on AWS**

Data events are what CloudTrail calls high-volume, data-plane operations. For Claude Platform on AWS the label applies to inference, batch, model, file, skill, user profile, and usage and cost actions. Examples include `CreateInference`, `ListModels`, `GetFile` and `UpdateSkill`. Claude Managed Agents actions are Data events as well, with two exceptions: vault actions and webhook actions, which CloudTrail classifies as Management events.